**`ant` releases before 1.39.0**

`ant` versions earlier than 1.39.0 ignore the project, workspace and location settings for Claude Models on Google Cloud (Anthropic managed). Requests from such a version of Anthropic's CLI may go to the Claude API instead of through the Google Cloud project. The release to use is the latest one, meaning 1.43.0 or later. The `ant apply` command has a version requirement of its own, separate from that number.